**Content marking on Claude Platform: two mechanisms**

Content marking, as reported on September 1, 2026, took two forms. Anthropic's text watermark is carried by text that Claude Fable 5.1 and Claude Mythos 5.1 generate. C2PA Content Credentials are carried by supported image, video, and audio files that Claude produces through the code execution tool, when those files are retrieved through the Files API on the Claude API. Neither form requires a change to requests or to response handling.